**I'm writing request parsing for our Inference hooks server. Which HTTP headers should I expect from Anthropic?**

Every Inference hooks request (Claude Enterprise only) carries three fixed headers:

| Header | Value |
| --- | --- |
| `Content-Type` | `application/json` |
| `User-Agent` | `anthropic-dlp/1` |
| `Accept-Encoding` | `identity` |

Two more sets depend on your organization's setup. Any custom request headers that your administrator configured are sent as well. The `webhook-*` signature headers appear once your organization has a signing secret, and those are the ones your server uses for signature verification. If a test request has no signature headers, check whether a signing secret exists yet.